The build of a solar panel layout advisor stops with `cannot find symbol`. Its Java developer wanted Claude Opus 5.6 to put more work into roofs with awkward shapes, and chained `.effort(...)` onto the request builder right after `.maxTokens(...)`.

`MessageCreateParams.Builder` in the Claude API Java SDK has no `.effort()` method. The effort parameter is nested one level down, in `OutputConfig` from `com.anthropic.models.messages`. The developer builds an `OutputConfig` with the chosen level and passes it to `.outputConfig(...)`:

```java
import com.anthropic.models.messages.OutputConfig;

MessageCreateParams params = MessageCreateParams.builder()
    .model("claude-opus-5-6")
    .maxTokens(16000L)
    .outputConfig(OutputConfig.builder()
        .effort(OutputConfig.Effort.HIGH)
        .build())
    .addUserMessage("Plan a panel layout for an L-shaped roof with a chimney.")
    .build();
```

On Claude Opus 5.6 this setting controls how deeply Claude thinks, and `HIGH` is a step above that model's default of `medium`.